**Q: How much did coding output change at Rocket Money while they built Rowan, and what drove it?**

The team's monthly code commits rose from 11 in December 2025 to 128 in July 2026, an 11x increase in seven months, as Rowan, Rocket Money's financial agent built on Claude, came together. Much of that gain came from widening who writes code. Rowan's product manager is the clearest example: she made her first commit on March 24, and within three months she ranked ninth out of 76 PR (pull request) authors across the entire Rocket Money repository.